Most of a newspaper editor's work arrives as conversation: a reporter messages her, a thread she joined keeps growing, a contributor emails a question. She wants to know what an automated catch-up would actually pull from those messages.

The digest skill in Anthropic's Enterprise Search plugin gives Claude separate instructions for the two kinds of messaging.

From chat, Claude searches for messages mentioning the user with `to:me`, checks the channels the user is in for recent activity, looks for threads the user participated in, and identifies new messages in key channels.

From email, Claude searches recent inbox messages, identifies threads with new replies, and flags emails with action items or questions directed at the user.

If the editor has both sources connected, the growing thread falls under the chat steps and the contributor's question under the email steps.